Dates matter in three places when preparing for an audit under Anthropic's Operations plugin: when upcoming audits and their deadlines fall, when evidence is to be collected, and when remediation is due. The `compliance-tracking` skill in the anthropics/knowledge-work-plugins repository gathers all three into a single component, which it calls the audit calendar.